Anthropic's trust and safety records about an end customer's `uprof_` ID outlast the Claude Platform user profile that the ID belonged to. Workspaces outlast it too, and the files and message batch results inside them stay stored. What disappears is the profile with the information that the developer provided for it, for example its `metadata`, `name`, and `external_user_details`. That is the scope of a user profile delete, the irreversible call `DELETE /v1/user_profiles/{id}`.